Someone who needs to get ready for a meeting, look at pipeline, plan a campaign, manage a quote or an order, or make an update in Salesforce can do each of these inside a conversation with Claude. A builder can go on to configure and customize Salesforce as well. The plugin that supports these tasks is Salesforce in Claude.